**`CustomZoomDelegate::onSessionJoin()` and audio start-up**

`CustomZoomDelegate::onSessionJoin()` is the callback where the Zoom plugin's "UI Integration Guide for Zoom Video SDK Windows" places its recommended audio fix. The method first checks that `m_pManager` is non-null. It then obtains an `IZoomVideoSDKAudioHelper*` through `m_pManager->GetSDK()->getAudioHelper()` and calls `audioHelper->startAudio()`. According to the guide, connecting audio is safe at this point because the session has been joined. The fix goes together with setting `sessionContext.audioOption.connect = false` for the join.

```cpp
void CustomZoomDelegate::onSessionJoin() {
    if (m_pManager) {
        // Now safe to connect audio
        IZoomVideoSDKAudioHelper* audioHelper = m_pManager->GetSDK()->getAudioHelper();
        audioHelper->startAudio();
    }
}
```